**Create in AWS** displays the setup file and commands for an Amazon S3 bucket in Enterprise Frontier Safeguards (beta) customer-owned storage, but only until the setup is verified. You reach this step by opening the **Connect storage** dialog in the Claude Console and entering your bucket's details. Stop there and save both the file and the commands, because the Claude Console doesn't show them after **Test setup** passes.